An engineering manager planning next quarter's work asks how large Zoom's AI API really is, so he can estimate how long a client wrapper would take. The Zoom plugin, a partner-built Claude plugin in Anthropic's knowledge-work-plugins repository, gives a count in its AI Services reference.

By that reference's account, the current Zoom AI Services OpenAPI surface is Scribe-focused and small. It has 6 endpoint operations spread across 4 path templates, and all 6 fall under a single tag, Scribe. A path template is a URL pattern, which may contain a placeholder such as `{jobId}`; operations outnumber templates because one path can accept two methods. The four templates are:

```
/aiservices/scribe/jobs
/aiservices/scribe/jobs/{jobId}
/aiservices/scribe/jobs/{jobId}/files
/aiservices/scribe/transcribe
```